Ownership of the bucket does not mean access to what is inside it. An organization on the Enterprise Frontier Safeguards (EFS) beta stores its Claude prompts, responses, and model reasoning in its own bucket, yet its team can't read them there, because they are encrypted in Anthropic's format. The organization may encrypt with a key of its own, which is recommended, or rely on a key that Anthropic manages. The term for this stored, unreadable material is Sealed Safety Data.